For two days, a developer at a greenhouse-automation company has hunted for a bug in her event collector. The Compliance API's Security posture endpoint shows an attestation, a recorded sign-off on a security control, yet her copy of the Activity Feed holds no matching event.

The collector may be working correctly. The Activity Feed does not record every change, so a gap can appear in two ways. The attestation can be older than the feed's first activity for that security control. In rare cases, a change has no activity at all. The feed can also deliver an activity late.

Her reconciliation code should therefore treat an attestation without an activity as a possible state, not an impossible one. The daily comparison of stored activities with current results has a decision-table row and placeholder rules for this case.